**Getting earlier work into Claude Enterprise**

Chats (which become tasks), sessions, projects, and scheduled tasks from a cloud-provider setup of Claude Desktop appear once the user signs in to the company's Claude Enterprise organization. The sign-in must happen on the computer used before, in the same Windows, macOS, or Linux user account. Nothing in the original Claude (third-party) work is altered. Before signing in, the user quits the app completely, including from the system tray or menu bar, and opens it again. Should Claude launch as it did before, the account menu's **Log out** leads to the welcome screen, where **Or sign in with Claude.ai** restarts Claude.